**Avoiding duplicate tools for people with both listings**

People who have both a developer's connector and that developer's Claude plugin should see a single set of tools. To get that result, the developer points the plugin bundle's MCP server configuration at the same URL as the connector. This belongs to the recommended order for listing a product in Anthropic's directory: submit the server as an MCP connector, and after that submit the plugin bundle whose skills show Claude how to use it.